Uncovered files under an enforced Claude Approvals policy are changed files that no rule covers, meaning no enforced rule with a `verdict` matches them (or its `if` excludes the repository's visibility). With one such file, Approvals sets requirements for the covered files only, but can still require one person for a protected file, one that controls how pull requests are reviewed. When no changed file is covered, normally no check appears. If GitHub requires the check on the default branch, it normally ends neutral, titled **Nothing ran, not blocking: no file is covered**, and GitHub counts that as passing.